**Managed Agents through Amazon Bedrock**

*Our team uses Claude through Amazon Bedrock, and I was told the Python SDK doesn't support Managed Agents there. Should we rule it out?*

That information is out of date. Version 2.16.0 of the Anthropic Python SDK, released on 2026-12-01, added support for Claude Managed Agents on Amazon Bedrock. Check which version your project has installed and move to 2.16.0 or later before trying it. The other API addition in that release was a new error code, `storage_not_ready`, which is worth adding if your code keeps a list of the error codes it recognizes.